**Q: My apply on a Claude Tag Slack channel failed when Terraform tried to clear a setting I hadn't put in the config. Is the channel half-changed now, and how do I get past this?**

The channel is not half-changed: when the API refuses to clear a setting, the apply fails and changes nothing. With the `anthropic_beta_claude_tag_slack_channel` resource of the Anthropic Terraform provider, there are two such cases. The API can refuse to clear `guest_policy`, the setting for what Claude does while a Slack guest is in the channel. It also refuses to clear an `environment_id` that names a restricted runner pool; `environment_id` identifies where Claude's sessions run.

Terraform attempted the clear because `settings` left the value out. The fix is to add the stored value to `settings` and apply again. Importing the channel and running a plan shows what is stored.